**Keeping the grader's bill out of the comparison**

An eval that uses an LLM to score outputs pays for two things: running the Claude application and running the judge. When both land in one cost figure, the gap between variants can shrink or disappear behind grading spend. The cost of the system under test stays clean if the judge's model and token usage are written to fields of their own, named `judge_model` and `judge_usage`.